DCF Analysis, the discounted cash flow part of the initiating-coverage skill's report template in the equity-research plugin of Anthropic's anthropics/financial-services repository, begins with a block of four key assumptions. Revenue growth is given as a compound annual growth rate (CAGR) over 2025-2029. The other three are the terminal growth rate, the weighted average cost of capital (WACC) and the EBITDA margin in the terminal year.